Vault management through `ant apply` first arrived in release 1.34 of the `ant` CLI. A project that keeps its Sentry MCP credential in a Claude Managed Agents vault and creates that vault with `ant apply` therefore needs 1.34 or a later release. That is the case for the Sentry autofix quickstart (`managed-agents/sentry-autofix` in anthropics/claude-quickstarts), which also lists `jq` and `@anthropic-ai/sdk` ≥ 0.125.0 among the things it needs.